Marta builds a tool for an architecture firm that sends floor-plan images to Claude. She wants to know whether she can control what the server does to a picture before the model looks at it, and what happens if she sets nothing.

In the Claude beta Messages API, the `BetaImageTransformationsParam` object configures the transformations the server applies to an image before the model observes it. Each key names a condition the server transforms images for, and the value under that key selects which transformation is applied.

Marta only needs to include the keys she wants to change, because any key she omits keeps its default behavior. Sending an empty object, `{}`, is equivalent to leaving the field out entirely. One place the object appears is the optional `transformations` field of `BetaMCPToolResultImageBlockParam`, an image from an MCP tool's result sent back from an earlier response.